# Troubleshooting failed Sign in with Claude attempts

These entries cover the part of Sign in with Claude (beta) that starts at the callback, the redirect from `auth.claude.com` back to your app's redirect URI.

## The callback has no `code`

An approved request returns `code`, `iss` and `state`. A declined one returns an error in place of the code:

```text
https://app.example.com/claude/callback?error=access_denied&error_description=the+user+declined+the+request&iss=https%3A%2F%2Fidentity.anthropic.com%2Fusers&state=RANDOM_STATE
```

After checking `state` and `iss`, look for `error` before reading `code`, and stop if it's there.

## Users see "You declined" but say they didn't

The value `access_denied` covers people who decline and also people who can't approve the request. Reword the message to say that the sign-in didn't complete.

## The `iss` check fails on every callback

Check the expected value first. It is `https://identity.anthropic.com/users`, not the `auth.claude.com` host that performs the redirect. Next, check decoding: the parameter arrives URL-encoded, and the exact comparison applies to the decoded string.

## The code can't be exchanged

An authorization code is valid for a single use and for 5 minutes. Look for a handler that sends the same code twice or delays the exchange, and call the token endpoint as soon as the callback checks pass.

## An ID token with the wrong audience or nonce is accepted

The ID token is the Anthropic-signed JWT that you receive for the code. Many JWT libraries verify `iss` and `aud` only when you supply expected values, although most handle the signature and `exp`. Pass `https://identity.anthropic.com/users` as the issuer and your client ID as the audience. Compare `nonce` in your own code against the random value stored when the sign-in began. Reject the token if any of these differs or `exp` isn't in the future.